**Q: I'm drafting my first protocol with the clinical-trial-protocol skill from anthropics/healthcare, and we'd like to keep some samples once the trial wraps up. Does the template want anything about participants agreeing to that?**

It does. Section 10.1.4, "Future Use of Stored Specimens and Data", of the skill's FDA/NIH clinical protocol template (`FDA-Clinical-Protocol-Template.md`) applies if intended specimens or residual specimens are retained after the study is complete. In that case the protocol should include the provisions for consent. It should also set out the options available for a participant to agree to future use. The instruction reaches beyond physical samples: it names the participant's specimens, images, and audio or video recordings.